An administrator at a solar installation firm has shared a token through the secrets manager, and the developer wiring Claude to the site-survey tools is tempted to drop it into the Helm values.

A Claude Enterprise MCP tunnel keeps its connect token, the credential that tunnel clients connect with, in a Kubernetes Secret. The Secret is named `tunnel-connect`, uses the key `connect-token`, and lives in a dedicated namespace. In bash or zsh, these commands create both and prompt for the token:

```bash
kubectl create namespace mcp-tunnel
(
  printf 'Connect token: '; read -rs TOKEN; echo
  [ -n "$TOKEN" ] && printf %s "$TOKEN" |
    kubectl -n mcp-tunnel create secret generic tunnel-connect \
      --from-file=connect-token=/dev/stdin
)
```

Success prints `secret/tunnel-connect created`. `values.yaml` refers to the Secret by name through `tunnel.connectTokenSecret`. If the install uses a name other than `mcp-tunnel`, substitute it as the namespace.